A two-lawyer team at a food distributor has never written down its contract standards, and one of them wants to think about answers before setup starts.

When no playbook exists, the cold-start interview of the commercial-legal plugin in Anthropic's claude-for-legal repository asks questions to capture one. The first three groups are these:

- **Limitation of liability:** the standard cap (12 months fees or a fixed dollar amount), accepted carveouts, and what the team has walked away from. Confidentiality, IP indemnity and gross negligence are named as typical carveouts, to be confirmed with the user.
- **Indemnification:** mutual or one-way from vendors, whether IP infringement indemnity is must-have or nice-to-have, and any indemnity categorically refused.
- **Data protection:** whose data processing agreement (DPA) is used, whether SOC 2 is required for all vendors or only those touching customer data, and whether subprocessor approval rights are blocking or notification.